The pager at a quiz-night question generator goes off several times a day, and by the time anyone looks, everything is fine. The alert fires the instant a job is seen as "taken but not confirmed."

That rule is too eager. In the queue statistics of self-hosted Claude Managed Agents (beta), returned by `GET /v1/environments/{environment_id}/work/stats`, the field `pending` counts items that a worker has claimed but not yet acknowledged. C# and Go name it `Pending`. The worker helpers acknowledge each item before processing it, so in normal operation the number stays near zero, and one non-zero reading isn't the fault condition.

The condition to alert on is a sustained non-zero value. It indicates a worker that stalled between claiming an item and acknowledging it. The team should require `pending` to remain above zero across consecutive checks before paging anyone.